**Why deleting one huge file may not fix a Claude Code disk error**

Removing a single large file frees one inode, the same as removing a tiny one, because each file takes one inode whatever its size. So when the volume holding Claude Code's temporary directory is running low on inodes, the cure is to delete a large number of files there and then let Claude retry the command. On macOS and Linux, `df -i <dir>` shows how many remain free. Claude Code flags this situation with a result line starting `Nearly out of inodes:`.